**Getting an argument instead of a recap**

To receive a board deck that takes a position, a user has to tell Claude Cowork what decision is at stake, which route to take through the connected tools, and which files to return. In Claude Academy's example, the decision is whether a platform consolidation is paying off despite churn. The route begins at a Q3 project tracker and follows each person outward. The files are a 12–15 slide PowerPoint with speaker notes, an Excel data appendix and a two-page Word brief. One instruction sets the tone: "Make an argument, not a summary."